# Design note: storage outside the database in a Docker Compose deployment of self-hosted Claude Managed Agents

This note covers a team that runs the Claude Managed Agents server on Docker Compose with a database, a secret manager, and the Files API turned on. Several kinds of data live somewhere other than the database, and each needs an owner.

**File contents.** The Files API puts contents in the team's file store, which can be a bucket or a directory. A file's name, size, and owner are held in the database. A database backup alone therefore doesn't capture the contents.

**Vault credential secrets.** The secret manager receives the secret of every vault credential created after it is configured. The team added it some time after launch, so secrets exist in two places: newer ones in the secret manager and earlier ones still in the database.

**Session workspaces.** Each session's `/workspace` files sit in a volume on the Docker host until the stack removes that volume. While the stack is stopped, it removes no volumes. Any member of the host's `docker` group can read these files, and that includes clones of private repositories, so membership of the group is also read access to the workspaces.

**Logs, traces, and metrics.** The server has no log files of its own and doesn't store traces or metrics. The lifetime of this data is whatever the team's log pipeline, collector, and tracing backend are configured to keep.